**I'm new to this. Which plans get Claude Design, and do I have to switch it on myself?**

As of June 17, 2026, Claude Design was in beta on paid plans, and the default setting depended on the plan. On Pro, Max, Ultra and Team it was on by default. Enterprise worked differently: Claude Design was off by default there and stayed off until an admin turned it on. An Enterprise user who found it disabled would need an admin to enable it. Anthropic gave these details in the claude.com changelog entry titled "Claude Design now follows your design system," which also placed Claude Design in the sidebar of the Claude desktop app.